**Q: I'd rather skip the guided setup. What are the manual steps to get the Managed Agents TypeScript MCP server working over stdio?**

After running `bun install` in `managed-agents/mcp-server-typescript` (anthropics/claude-quickstarts), the stdio path takes three steps:

```bash
ant auth login            # or put ANTHROPIC_API_KEY in .env (cp .env.example .env)
printf 'CLAUDE_ENVIRONMENT_ID=%s\n' \
  "$(ant beta:environments create --transform id --raw-output < environment.yaml)" >> .env
claude mcp add managed-agents -- bun --env-file="$PWD/.env" run "$PWD/src/server.ts"
```

The first command authenticates you with Anthropic. The second creates the environment that sessions boot from, using `environment.yaml`, and appends its ID to `.env` as `CLAUDE_ENVIRONMENT_ID`. The third registers the server under the name `managed-agents`, with Bun loading `.env` and running the stdio entrypoint `src/server.ts`.